Script readers at a film production company use an agent to write coverage of screenplays. The developer logs an incoming notification, finds little more than a type and some IDs, and suspects that a proxy is cutting off the body.

Nothing is being cut. The payload of a Claude Managed Agents webhook is thin on purpose, holding the event type and resource IDs. Details such as `outcome_evaluations` and credential secrets are deliberately absent. A handler that needs more than the notification fetches the resource. With the Python SDK, where `event` is the result of `client.beta.webhooks.unwrap()`:

```python
data = event.data
if data.type == "session.status_idled":
    session = client.beta.sessions.retrieve(data.session_id)
    notify_user(session)
```

The fetch returns the current state. One detail needs a different call: `stop_reason` is not on the session object and comes from listing the session's events.